Mei coordinates events and wants Claude to follow her team's checklist format in their Slack channel. She has no admin role, so she has been sending wording changes to IT and waiting.

With Claude Tag, she can usually make the edit herself. The footer of any Claude reply in the channel links to the **Configure** page, where channel members reach the channel's custom instructions, the standing guidance Claude reads in every session there. Admin settings aren't needed. By default this is open to anyone in the channel who is also a member of the Claude organization, unless the **Channel member edits** setting blocks it.

The **Configure** page and admin settings write the same instructions. IT will see Mei's change in the **Channel instructions** field, and she will see any edit they make there.